**Artist tools in Viberate music data**

Viberate music data, a plugin in the Claude marketplace that brings music industry data inside Claude, lists eight tools whose names start with `get_artist_`:

```
get_artist_audience
get_artist_chart
get_artist_details
get_artist_events
get_artist_metrics
get_artist_spotify_playlists
get_artist_top_tracks_by_channel
get_artist_tracks
```

This is the largest group of tools on the plugin's listing, compared with four `get_track_` tools and three `get_festival_` tools. A separate tool, `search_artists`, also appears on the listing among the search tools.